A file in a Code Modernization plugin project can be traced back to its stage by name. `BUSINESS_RULES.md` and `DATA_OBJECTS.md` belong to extract-rules. `topology.json`, `TOPOLOGY.html`, `extract_topology.*` and `*.mmd` files belong to map, while `ASSESSMENT.md` and `ARCHITECTURE.mmd` are listed under assess. `PREFLIGHT.md` marks preflight. The person's stated wishes are kept in `INTENT.md`, the intent artifact, which `/code-modernization:modernize` writes. These pairings make up the opening rows of the inventory table in `modernize-status`.